"The server is back on the old version and the records look right, so how do I get agents working again?" asks an engineer at a bike-share company midway through a rollback on Kubernetes.

His restore of self-hosted Claude Managed Agents started the server without its sandboxes so that he could correct the records first. He now starts any workers that he stopped, then deploys the sandbox chart from the top directory of the old release's archive:

```bash
helm upgrade cma kubernetes/chart --namespace cma -f cma-values.yaml --wait
```

Deploying this chart restarts the dispatcher. One run covers one environment, so he repeats the command for each, replacing the Helm release name, the namespace and the sandbox values file with that environment's own.

The step permanently deletes the `/workspace` files of sessions created since the backup, even with idle cleanup off. Anything he wants from those sessions must be copied out beforehand.